A bootcamp instructor wants students to see only course reminders while Claude Code is working, with none of the stock hints mixed in.

Setting `excludeDefault` to `true` inside `spinnerTipsOverride` hides the built-in spinner tips and shows only the custom ones. Claude Code honors the field from user settings, the `--settings` flag, and managed settings, not from project or local settings, so each student can put it in `~/.claude/settings.json`:

```json
{
  "spinnerTipsOverride": {
    "excludeDefault": true,
    "tips": ["Commit after each passing test"]
  }
}
```

If the built-in tips still appear, the custom ones may have failed to load. When Claude Code can't load any of your tips, for example because `tipsFile` names a file that doesn't exist or every entry is invalid, it keeps the built-in rotation instead of leaving the spinner empty.